**A message of unknown fate in the Claude Code VS Code extension**

Sometimes the link between the VS Code extension and the `claude` process ends with no error while a message is still unacknowledged or unfinished. Whether Claude Code processed that message is then unknown to the extension, which is why it tells you to send it again. Before v2.1.336, the notice read:

```text
The connection to Claude Code ended before this message completed — it may not have been processed, so please send it again.
```

Its later form is `The connection to Claude Code ended. Your message may not have been processed. Send it again.`